# Four misreadings of Anthropic's Acme Insurance prompt, corrected

These corrections concern the `config.py` file of the Acme Insurance support chatbot, Anthropic's Python example for the Claude API, which runs on Claude Opus 5.6.

**"The combined prompt includes Eva's persona."** It does not. `IDENTITY`, the system prompt that sets the assistant's role as Eva, stays outside the join, which takes exactly five constants and uses one space as the separator:

```python
TASK_SPECIFIC_INSTRUCTIONS = " ".join([STATIC_GREETINGS_AND_GENERAL, STATIC_CAR_INSURANCE, STATIC_ELECTRIC_CAR_INSURANCE, EXAMPLES, ADDITIONAL_GUARDRAILS])
```

**"The electric car block is a copy of the car block."** `STATIC_ELECTRIC_CAR_INSURANCE` covers different ground. After the phrase "In addition to standard coverages, we offer:", it lists extras: safeguarding expensive battery systems, covering home charging equipment, and adapting to the rapidly evolving world of electric vehicles.

**"Unsold products appear only in the rule list."** `ADDITIONAL_GUARDRAILS`, the constant of written rules, does instruct the bot to decline politely when an insurance type isn't offered. `EXAMPLES`, the constant of sample chats, shows the same behavior in action. There a customer asks about commercial insurance, and the assistant responds, "Unfortunately, we don't offer commercial insurance at this time," before turning to car and electric car insurance.

**"The quote sample gives the customer a price."** No price appears in it. The assistant gathers details and announces that the quoting tool comes next. Its questions correspond to the required inputs of `get_quote`, the client-side tool through which Claude signals the application to compute a monthly premium:

| Question in the sample | Required input |
|---|---|
| Make and model of the vehicle | `make`, `model` |
| Year it was manufactured | `year` |
| Approximate miles driven | `mileage` |
| Age of the primary driver | `driver_age` |